A portfolio manager remembers that her team studied a packaging company some time ago. The notes sit in one system, purchased market data in another, and memos are scattered across internal files. She wants one answer that shows where each piece came from. Anthropic's guide "The AI investment firm" treats this as researching the team's archives. Claude Enterprise, it says, connects to internal document search, vendor data and the research management system, which is where a firm keeps its analysts' research. Because of those connections, teams get answers that cite multiple sources. The manager can ask Claude about the packaging company and receive a reply with citations to the material behind it. The guide also lists searching the team's past notes and models among the outcomes for analysts.